Finding meetings, collecting one meeting's assets, listing a user's cloud recordings and retrieving recording resources are four jobs, and each has its own tool: `search_meetings`, `get_meeting_assets`, `recordings_list` and `get_recording_resource`, in that order. Together these make up the complete set of four tools that the Zoom plugin's tool reference, in the anthropics/knowledge-work-plugins repository, lists for the main Zoom MCP server.